Lucia, a freelance web designer, likes following her running sessions from her phone but always starts new work at her desk. She has no use for her computer's project folders being offered on the phone as places to begin a session.

In the Claude Desktop app's Code tab, Remote Control handles both jobs: connecting sessions to her other signed-in devices and offering folders to those devices for new sessions. She opens **Settings > Code** or **Settings > Claude Code** and goes to the **Use Remote Control from your phone and other devices** dropdown. Both **Off** and **Only continue existing sessions** stop Desktop from offering her folders. Because she still wants new Desktop sessions to connect, she selects **Only continue existing sessions**; with **Off**, new sessions wouldn't connect automatically.